**Case study: the `auto` policy type that would not resolve**

A team maintained four services that created agents in Claude Managed Agents, written in C#, PHP, Java and Go. They wanted `auto`, the permission policy that has the server evaluate each tool call. A Ruby prototype had worked at once, since Ruby, like Python and TypeScript, passes `{"type": "auto"}` untyped, as a hash in Ruby's case.

The C# service failed to build because its SDK predated the typed policy. The team checked each service against the first release that has the type and wrote the matching expression.

C# 12.48.0 or later:

```csharp
PermissionPolicy = new BetaManagedAgentsAutoPolicy()
```

PHP 0.48.0 or later:

```php
permissionPolicy: BetaManagedAgentsAutoPolicy::with()
```

Java 2.63.0 or later:

```java
.permissionPolicy(BetaManagedAgentsAutoPolicy.builder().build())
```

Go 1.72.0 or later, inside the `PermissionPolicy` union:

```go
OfAuto: &anthropic.BetaManagedAgentsAutoPolicyParam{}
```

Three services share the class name `BetaManagedAgentsAutoPolicy`, while Go uses a union arm called `OfAuto`. The Java service could not be upgraded that week, so its agent-creation request was built with `ant`; cURL is the other route on an older release.

A TypeScript admin script raised a smaller problem: a type error on the object literal. TypeScript and Python type-check `{"type": "auto"}` only from the release that adds it, although the wire API accepts the value regardless.

During review, one engineer proposed deleting the approval code. It stayed. When the server reaches no determination under `auto`, the call pauses exactly as under `always_ask`, and the client must still send a `user.tool_confirmation` event. With async tools, only that call waits, and `session.status_idle` might not be emitted.